At an online retailer that uses Claude Code through Google Cloud's Agent Platform, the tooling administrator spots a session running on a model he never approved. Nobody selected it. The developer's usual model was unavailable and Claude Code picked a replacement.

This is availability fallback. On Amazon Bedrock, Google Cloud's Agent Platform and Microsoft Foundry, it can choose a replacement model outside a prefix-matched `availableModels` allowlist, the list that administrators use to restrict model selection. Setting `availableModels` alone therefore leaves this path open on those three providers. To keep the replacement on the allowlist, the administrator also sets `enforceAvailableModels` in managed settings. One side effect applies: while `enforceAvailableModels` is on, Claude Code ignores the `ANTHROPIC_DEFAULT_MODEL` variable, which otherwise chooses the model that new sessions start on by default.